Email trouble with risk detection on a self-hosted Claude Managed Agents server can take two forms. In the first, a message that was due never shows up. Sending a test email and looking through the server log for `refused some addresses` and `risk detection email` are the diagnostic steps. In the second, messages arrive without a link to the console, which you resolve by applying a change that sets `console.url`.